# How to delete a skill with curl on the Claude API

These steps remove a skill through Delete Skill, a beta-reference endpoint of the Claude API, using curl against `api.anthropic.com`.

**1. Set two shell variables.** Put the ID of the skill in `SKILL_ID` and your API key in `ANTHROPIC_API_KEY`.

**2. Send the request.** The method is `DELETE` and the path is `/v1/skills/{skill_id}`, with the skill's ID as the last segment:

```bash
curl https://api.anthropic.com/v1/skills/$SKILL_ID \
    -X DELETE \
    -H 'anthropic-version: 2026-10-21' \
    -H "Authorization: Bearer $ANTHROPIC_API_KEY"
```

**3. Read a successful reply.** With status 200, the body is a `BetaDeletedSkill` object. In the sample below, `"type": "skill_deleted"` marks the result, while `id` and `skill_id` both repeat the identifier of the skill:

```json
{
  "id": "skill_01JAbcdefghijklmnopqrstuvw",
  "skill_id": "skill_01JAbcdefghijklmnopqrstuvw",
  "type": "skill_deleted"
}
```

**4. Read a failed reply.** Look at `error.details.error_code` in the response body, which is where Delete Skill places its own error codes. There are two of them, `claude_code_key_creator_not_member` and `organization_on_hold`, and both arrive with HTTP status 400. Because they share a status, only the body tells them apart.

**5. Allow for other failures.** The general HTTP errors that any Claude API method can return also apply to Delete Skill, so a script should handle responses that carry neither of those two codes.